Every time a spammy site appears in a knitting pattern finder, someone adds it to the exclusion list, which has grown very long. Lookups have begun to fail. The developer shortened users' questions, and nothing improved.

The finder calls Claude's web search tool on the Messages API with `blocked_domains`, and two size-related error codes can come back inside a `web_search_tool_result` block of a 200 response. `query_too_long` means that the search query itself exceeds the maximum length. `request_too_large` means that the search request is too large, typically because of a long domain filter list. The logs show the second:

```json
{
  "type": "web_search_tool_result_error",
  "error_code": "request_too_large"
}
```

The list of domains is the first thing to shorten. If the team switches to a short `allowed_domains` list of trusted pattern sites, it must remove `blocked_domains`, since a request with both gets a 400 error.